**Reply to a new teammate: getting started with Claude Opus 4.6**

Hi Priya,

You asked what to type in the model field and whether the screenshot-triage tool can stay on this model.

The model field depends on where the request goes. Six platforms offer Claude Opus 4.6, and five of them take `claude-opus-4-6` unchanged: the Claude API, Microsoft Foundry, Claude Platform on AWS, and both versions of Claude Models on Google Cloud (Google managed and Anthropic managed). Amazon Bedrock is the exception. There the model sits on the `bedrock-runtime` endpoint, you reach it through the InvokeModel or Converse API, and the ID is `global.anthropic.claude-opus-4-6-v1`. Having "AWS" in the name does not settle the question, because Claude Platform on AWS uses the short ID and Bedrock uses the long one.

For the triage tool, the input types fit. Claude Opus 4.6 accepts text and images and returns text, so a screenshot plus a bug description can go in and a written summary comes out. Its context window is 1M tokens.

You will also see two dates about what it knows. May 2025 is the reliable knowledge cutoff, the point through which the model's knowledge is most extensive and reliable. August 2025 is the training data cutoff. They are separate figures, so quote the right one.

As for staying: the model was released on February 5, 2026, and its status is Active (legacy). It still works, and retirement will come no sooner than February 5, 2027. Anthropic suggests that developers consider migrating to Claude Opus 5.6, the current Opus model, so please add that evaluation to your backlog.

Tomas